`ModeAgent` is a class defined in the Claude API's Python orchestration mode example. It is an agent loop whose orchestration mode (default fan-out to parallel subagents) is toggled with mid-conversation system messages, which only supporting models and platforms accept. The mode starts on, and `set_mode(False)` turns it off within the same session. `MODEL` is `"claude-opus-5-6"`, and `task` holds the user's request.

```python
agent = ModeAgent(MODEL)
print(agent.turn(task))
agent.set_mode(False)
print(agent.turn("Briefly summarize what you found above, no fan-out needed."))
```

The second `turn` call runs with the mode off.